With 1,500 cases in an eval for a Claude API application, getting a judgment on every one takes about 1,500 calls to a cheap model, since the bill scales with the size of the set. Each call is isolated from the others, applies a tightly written audit prompt to a single case and hands back a structured verdict for aggregation. Because of that expense, the run is offered explicitly and started only after asking. The technique, suited to sets past a few hundred items, is the tier 3 per-case LLM auditor.